**`overloaded_error` in Claude API streams**

`overloaded_error` is an error event that the Claude API can deliver inside a streaming response. Its counterpart outside streaming is an HTTP status code: in a non-streaming context, the same condition would normally correspond to status 529. This mapping appears as a reference answer, meaning the expected answer to a test question, in the evaluation set of the Claude Cookbook guide on Retrieval Augmented Generation (RAG), published July 2, 2024.